To find what each organization in a Claude for Government tenant is estimated to have cost in October 2026, a script calls the Analytics API's cost path, grouped by organization. The host below is a placeholder; **Settings > Admin API keys** in the tenant admin portal gives the real address and an example curl command.

```http
GET https://<claude-for-government-host>/gateway-api/v1/organizations/analytics/cost?starting_at=2026-10-01T00:00:00Z&ending_at=2026-11-01T00:00:00Z&group_by[]=organization_id
x-api-key: <your-tenant-usage-key>
anthropic-beta: analytics-usage-cost-2026-08-24
```

Paths and headers match those of the Analytics API in general. The credential in `x-api-key` is a tenant usage key, a beta feature.